Left Arrow and Ctrl+Z are the two keys for getting out of an attached background session in Claude Code. Attaching with `claude attach` or from agent view puts the terminal on its alternate screen, which lacks native scrollback, including in screen reader mode. Left Arrow gets back out when the prompt is empty. Ctrl+Z is the key to use if a dialog has focus.